**Q: We access Claude through AWS billing and IAM. Can we use Managed Agents webhooks and multi-agent setups there, or are those missing?**

They're there. Claude Platform on AWS, which provides the Claude API on Anthropic-managed infrastructure with AWS billing and IAM authentication, gained three Claude Managed Agents features on May 29, 2026: webhooks, multiagent orchestration, and self-hosted sandboxes.

The release also brought new IAM actions and a managed policy named `AnthropicSelfHostedEnvironmentAccess`. Because Claude Platform on AWS authenticates through IAM, review those new actions and that policy when you set up permissions for these features.